# Pull request: let the invoicing agent attach files

**Summary.** This change enables `file_upload` in the browser use tool, the Claude API toolset through which Claude acts in a browser that our application runs. The member is off by default.

```json
{
  "type": "browser_toolset_20260801",
  "configs": { "file_upload": { "enabled": true } }
}
```

**Why now.** An optional member should be enabled only when the executor (our code that carries out Claude's calls) implements it and the task needs it. This change adds the handler, and the vendor portal task requires an attachment.

**Behavior.** The handler assigns files straight to an `<input type="file">` element, which is more dependable than operating a native file chooser. The target must be an element reference, for example `{"type": "ref", "ref": "ref_12"}`.

**How files are named.** A call may carry `paths`, `document_ids` or both. Our executor can read the application's files directly, so `paths` on its filesystem apply, such as `["/home/user/uploads/summary.pdf"]`. Deployments without that access use `document_ids`, identifiers that the application defines for files it has staged. If we add them later, they must resolve only to files staged for the current task, as `paths` do.

**Safeguards for reviewers to verify.** Claude composes paths while reading untrusted pages, so an unrestricted handler would let a malicious page send any file the executor can read to a site it controls.

- Each path is resolved, following symlinks and `..` segments, before it is checked.
- Anything outside the dedicated, allowlisted upload directory is refused.
- That directory contains only files intended for the task.
- It is not the browser's download directory. Reusing that one would make every file a page causes the browser to download available for upload.